**Q: I'm new to LangChain and want to build an XML agent with Claude in Python. What pieces do I need, and do I have to write the prompt myself?**

Three pieces are required: a prompt, an LLM and a list of tools. You can skip writing the prompt, because LangChain hub has a prebuilt one for conversational XML agents, meaning agents that express tool calls in XML tags. The Claude Cookbook tutorial "Claude RAG agents with LangChain v1" (March 14, 2024, langchain 0.1.11) downloads it like this:

```python
from langchain import hub

prompt = hub.pull("hwchase17/xml-agent-convo")
```

The tutorial's install step includes `langchainhub==0.1.15`. For the other two pieces, it uses a `ChatAnthropic` connection to `claude-opus-5-5` as the LLM and a list holding a single arXiv search tool.